**Q: DPoP in MCP: done or not?**

It is planned, not finished. DPoP stands for Demonstrating Proof of Possession. The Model Context Protocol (MCP) roadmap last updated on 2026-11-16 assigns it to the Agent Identity Working Group, under the priority area "Agent Identity and Enterprise-Ready Security." That group is itself still forming during this roadmap period. Its DPoP deliverable has two parts: finalizing the specification and working toward widespread adoption. Because the roadmap records current thinking rather than firm commitments, the item could be delivered differently than described or be deferred, so don't assume that it will land in a particular MCP specification release.